**Not downloadable (400) in the Files API**

Not downloadable is the 400 error that the Files API returns when you try to download a file you uploaded yourself, since uploads have `"downloadable": false` in their metadata. Only files created by skills or the code execution tool can be downloaded. In the Python SDK, this call works for a generated file's `file_id` and fails for an upload's:

```python
file_content = client.files.download(file_id)

file_content.write_to_file("downloaded_file.txt")
```